A startup CTO hesitates to approve a rebuild because she expects it to consume months and raise running costs. Sachin Malhotra's report on Anthropic's test selection service, published September 14, 2026, speaks to both concerns. The service decides which tests run on each code change. Anthropic replaced a singleton, one process holding the state, with a distributed architecture of stateless workers and an in-memory data store. According to Malhotra, the new design is more expensive to run, but it is much easier to scale and to memory profile than the shaky singleton was. The project took a single engineer three weeks. He estimated that a year earlier it would have taken closer to a quarter.